Retries or outright failure typically follow when an MCP tool answers a stale state handle with nothing more than "invalid argument". A message such as "basket `bsk_a1b2c3` has expired" names the cause, and the model can then call the `create_*` tool for a fresh handle (the ID that names server-held state). SEP-2567, created 2026-03-11 for the Model Context Protocol, accordingly recommends, without requiring it, that errors for expired or destroyed state say what happened.